Section 10.1.9.1, "Data Collection and Management Responsibilities", of the NIH/FDA clinical trial protocol template in Anthropic's anthropics/healthcare repository asks authors to detail the type or types of data capture and any relevant data standards or common data elements. The protocol should specify whether capture is paper or electronic, distributed or central, and batched or ongoing, with any related requirements, and should give the expected time for submitting case report forms (CRFs). Further details should go in the MOP or the data management plan: source documentation, CRFs, form-completion instructions, data handling procedures and data monitoring procedures.